A platform engineer named Deshawn looks after about 300 small service repositories. His director asks for automated fixes to failing checks on all of them, and he starts drafting a schedule that covers the full list.

The tool he plans to use is PR Steward, which a Claude organization turns on from the **Claude Ship** page. It pushes commits to pull requests to address review feedback, and attempts to fix failing checks and resolve merge conflicts. It has a ceiling that affects his schedule: PR Steward can be turned on in up to 256 repositories. A list of 300 doesn't fit, so Deshawn has to choose at most 256.

For each one he picks, he requires reviews with GitHub branch rules, adds the repository under **Repositories**, clicks **Edit** to turn on **Steward**, and tests it on a pull request.